`header_names` is a read-only List of String on each item of `anthropic_telemetry_destinations`, a data source in the Anthropic Terraform provider. It gives the names of the request headers registered for a telemetry destination. The list contains names only, because header values are write-only and are never returned.